**Which GIS Cloud MCP tools does Claude call to make or change things?**

The GIS Cloud MCP server, which supplies Claude's tools for GIS Cloud, includes a set of creation and modification tools. For new objects there are `create_map`, `create_layer`, `create_feature`, `create_form`, `create_table`, `create_table_row` and `create_bookmark`. Three more work on existing objects: `add_table_columns`, `bind_form_to_layer` and `bulk_update_features`. These are write operations, and GIS Cloud's Claude marketplace listing says the server follows a propose-confirm model in which the user approves every write.